Earnings notes, initiations, model updates, and thesis and catalyst tracking are what a user of Anthropic's anthropics/financial-services repository gains by installing the equity-research plugin. Work on a transaction calls for a different bundle. Confidential Information Memorandums (CIMs), teasers, process letters, buyer lists, merger models and deal tracking all come from the vertical plugin that Claude for Financial Services names investment-banking.